Once you have written a wrapper script such as `/etc/claude/session-wrapper.sh` for per-session setup, the Claude Code self-hosted runner has to be told where it is. You do that at runner startup, in a self-hosted environment (public beta for Team and Enterprise plans), where the runner executes cloud sessions on your infrastructure:

```bash
claude self-hosted-runner --environment-secret-file /etc/claude/environment-secret --base-dir '<writable-dir>' --exec-path /etc/claude/session-wrapper.sh
```

`<writable-dir>` is a placeholder to fill in. The script's path goes either in the `SELF_HOSTED_RUNNER_EXEC_PATH` environment variable or, as shown here, after the `--exec-path` flag.